Every morning Sofia, a QA engineer, has Claude Code run the same saved routine for inspecting her test suite, and she is tired of approving the same few actions by hand each time.

Her routine is an Agent Skill, so she can add the optional `allowed-tools` field to the YAML frontmatter at the top of its SKILL.md. The field pre-approves the tools it lists, and Claude can then use them without a permission prompt. It suits a skill that relies on the same handful of tools on every run:

```yaml
allowed-tools: Read, Grep, Glob, Bash
```

The approval is temporary. It covers the rest of the turn that invoked the skill and clears when Sofia sends her next message. Listing `Bash` on its own pre-approves shell commands in general, so she should keep that for skills she trusts or narrow it to a pattern.